Some gateways serve Claude models under aliases of their own that include neither `claude` nor `anthropic`. Claude Code's model discovery ignores such IDs when it reads the `/v1/models` response, so it doesn't add them to the `/model` picker even though a Claude model sits behind each one. Developers can still add these aliases by hand, using Claude Code's model configuration variables.